Calls to the Claude API can vanish from traces, or slip past HTTP stubs, after a project upgrades to `anthropic` Python SDK 1.x, with no import error to announce the problem. The SDK now uses `httpx2`, while the tooling still patches the old `httpx` package and so misses those requests. Libraries affected in this way include `vcrpy`, `pytest-httpx`, `respx`, Sentry's `httpx` integration and OpenTelemetry's `HTTPXClientInstrumentor`.